**The skill hook limit in Claude Code**

The skill hook limit, present in Claude Code v2.1.304 or later, caps the hooks that skills can register through their frontmatter in one session. It applies to each source of skills separately: your project, your personal skills folder, and every individual plugin each count as a source. Skills from a single source can register at most 1,024 hooks, and the matchers of those hooks can total at most 16,384 characters. A matcher that has several hooks under it is counted once per hook.